A data engineer wants to start a large job on a Model Context Protocol (MCP) server, read its report, and then watch the server's log, all from her terminal and without connecting afresh for each step.

`mcpdo`, which holds a connection for you where the MCP Inspector's `--cli` mode reconnects on every invocation, covers the whole sequence:

```bash
mcpdo connect my-server
mcpdo @my-server tools/call --task start_job size:=large
mcpdo @my-server tools/call get_job_report
mcpdo @my-server logging/tail
mcpdo disconnect my-server
```

`mcpdo connect` opens the session, and `@my-server` directs each later command to that connection. The `--task` call is task-augmented on a legacy connection and blocks until the task finishes, so she asks for the report afterwards. `logging/tail` is long-lived, and Ctrl-C stops it. `mcpdo disconnect` ends the session. The connection handles one call at a time.